**My team ports a Python agent definition to Java and C#. What do fields like `max_content_tokens` become in those SDKs?**

Casing follows the language. For Claude Managed Agents (beta header `managed-agents-2026-04-01`), the Java and PHP SDKs use camelCase, and the C# and Go SDKs use PascalCase:

| Python | Java, PHP | C#, Go |
| --- | --- | --- |
| `allowed_domains` | `allowedDomains` | `AllowedDomains` |
| `blocked_domains` | `blockedDomains` | `BlockedDomains` |
| `user_location` | `userLocation` | `UserLocation` |
| `max_content_tokens` | `maxContentTokens` | `MaxContentTokens` |
| `allowed_hosts` | `allowedHosts` | `AllowedHosts` |

The first four fields belong to the `web_search` and `web_fetch` entries of the agent toolset, whereas the last one is an environment networking field. In C# and Go, the toolset's `configs` array is also capitalized, as `Configs`.